Claude Managed Agents is a beta feature, identified by the beta header `managed-agents-2026-04-01`, on the Claude API and on Claude Platform on AWS. The beta status extends to the prebuilt workers that serve a `self_hosted` environment. The feature is not eligible for zero data retention (ZDR), with one exception: self-hosted Managed Agents under Legacy ZDR. Sessions are stateful resources, and their transcripts persist until you delete them.